**Comparison: the daily briefing and overnight account scoring in Claude Cowork**

Members of Anthropic's sales team use both of these Claude Cowork workflows, and both appear in Anthropic's webinar "How Anthropic's sales team run their week with Cowork." They differ in timing, output and audience.

| | Daily briefing | Account scoring |
|---|---|---|
| Other name | Daily prep stack | Overnight account-scoring routine |
| When it runs | Daily, before the seller's first meeting | Overnight |
| What it does | Assembles the seller's data | Scores accounts |
| What comes out | A briefing | An interactive dashboard |
| Who uses it | The seller | Sales reps, who prospect from the dashboard |

The briefing prepares one person for the day ahead by gathering their data in advance of the first meeting. The scoring routine works across a large set of accounts. Anthropic says that it scored 4,000 accounts so that account executives (AEs) knew where to focus.

The webinar also explains how a team stays in control of its Claude Cowork sales workflows, and it names three points. Prompts are written in plain language. A human approves every send. Salesforce and the data warehouse stay the system of record, the authoritative place where the team's data is kept.